**Q: `skills.create` vs `skills.versions.create` in the Anthropic Python SDK: both return an `.id`. Same thing?**

They return different identifiers. `client.skills.create` makes a brand-new custom Agent Skill, and its `.id` is the `skill_id` (like `skill_01AbCdEfGhIjKlMnOpQrStUv`). `client.skills.versions.create` adds a version to a Skill that already exists, and its `.id` is the version ID (like `skver_01AbCdEfGhIjKlMnOpQrStUv`).

```python
from anthropic.lib import files_from_dir

client = anthropic.Anthropic()

skill = client.skills.create(files=files_from_dir("financial_skill"))

new_version = client.skills.versions.create(
    skill_id=skill.id,
    files=files_from_dir("financial_skill"),
)

entry = {"type": "custom", "skill_id": skill.id, "version": new_version.id}
```

In a Messages API request, the first ID goes in `skill_id` and the second in `version` of the Skill's entry under `container["skills"]`. Use the first call for the initial upload and the second for later updates.